Why did the announcement end where it did? A ferry operator's signage service generates delay notices with Claude over plain HTTP, and its author wants to record the cause. She inspects the very last event of the stream and finds nothing useful there.

The Claude API's raw Server-Sent Events stream reports the cause one event earlier. `message_delta` holds a `delta` object, and `delta.stop_reason` gives the reason that generation ended, for example `"end_turn"`. The closing `message_stop` event has no field other than `type`.

```
event: message_delta
data: {"type":"message_delta","delta":{"stop_reason":"end_turn"},"usage":{"output_tokens":12}}

event: message_stop
data: {"type":"message_stop"}
```

Her parser should save `delta.stop_reason` when `message_delta` arrives and treat `message_stop` purely as the signal that the message is complete.